Before a quarterly business review, a regional sales director named Tomasz needs to know which territories are falling short. The last spreadsheet he received gave him totals with no way to see how they were built.

Prophecy uses nearly this case to illustrate Prophecy DataGPT, its plugin for Claude. The user asks, "Which regions are behind on pipeline this quarter?" According to Prophecy, DataGPT pulls CRM exports and warehouse tables, cleans and matches the records, and applies the user's rules. It returns the answer together with the visual workflow behind it.

Tomasz would then have three ways to go deeper. He can inspect any step of the workflow, open the code, or say in plain language what should change. Because the workflow arrives with the result, he can see how the regional figures were produced.